**We changed clouds hoping to get out of beta for refusal retries. Does that work?**

*Our team avoids beta features where possible. If the SDK's automatic retry on refusals is beta on the Claude API, is it further along on Bedrock, Google Cloud or Foundry?*

Switching platforms doesn't change the status. Client-side fallback, the SDK middleware that resends a refused request to other models you list, is in beta everywhere it's offered: the Claude API, both Amazon Bedrock options, Claude Platform on AWS, both Claude Models on Google Cloud options, and Microsoft Foundry. It covers select models only, and the list varies by platform. It works only with the Messages API, where the middleware handles calls to the SDK's beta Messages methods. Managed Agents doesn't have client-side fallback.